**After a Claude project tag key moves to "Any value," why would the Admin API still refuse one particular value?**

Check whether that value was archived on the key's list. Switching a project tag key to **Any value** doesn't discard its list of values. The key keeps the list, and values archived on it stay refused after the switch.

This is easy to miss from code, because the Claude Admin API (project tags are in beta) doesn't return the list for a tag key that was switched to any value. You can't look up the archived entries through the API. Restoring an archived value is something an organization owner does on the tags page in claude.ai.